Counts in Google Search Console may disagree when chart totals, aggregate API requests, dimensional rows and CSV exports are compared. Reconciling them calls for keeping four things distinct: privacy omissions, row caps, aggregation and sampling. For that situation, the plugin GSC (Search Console) Optimizer - Automations.app, listed in the Claude marketplace, includes a reconciliation skill whose identifier is `gsc-api-completeness-reconciliation`.